**Q: I'm new to the Compliance API and found the endpoint for downloading files that Claude created, but it wants a `claude_gen_file_id`. Where am I supposed to get that?**

It comes from the messages of the chat in which the file was created. Call the Compliance API's `GET /v1/compliance/apps/chats/{claude_chat_id}/messages` for that chat. In the response, look through the `chat_messages` list: the ids sit in each message's `generated_files` entries, at `chat_messages[].generated_files[].id`.

Take one of those values, such as `claude_gen_file_abc123`, and place it in the download path, `GET /v1/compliance/apps/chats/generated-files/{claude_gen_file_id}/content`. That second request returns the binary content of the file the assistant produced through tool use. So the workflow takes two calls: read the chat's messages first, then download by id.